**How Tabnine usage spreads beyond coding**

Tabnine is an AI coding assistant that uses Claude, but its customers do not always stop at code. Anthropic's case study of Tabnine says that once customers see the value in the context of coding, they often expand their usage into customer service and internal knowledge management. The case study says this makes Tabnine "stickier" within organizations.